A salary negotiation simulator has Claude play both the recruiter and the candidate. To produce the other side's line, the code flips the roles in the history, so that everything one character said becomes a `user` message for the other. The Claude API returns a 400 `invalid_request_error`:

```text
messages.{i}.content: thinking blocks may only be in `assistant` messages
```

The flip carried whole replies across, including their thinking blocks, which hold the reasoning that Claude did before answering. The API accepts those blocks only in `assistant` messages.

Move each thinking block back to the assistant message that it came from. For the simulator, that means one history per character. The character's own replies stay unchanged as `assistant` messages, and the opponent's words go into `user` messages. To get those words, pick blocks by `type` and read the `text` blocks.